Which model to use, what system prompt to give it, and which tools, MCP servers and skills it has are settings that Claude Managed Agents (beta) gathers in one definition. This Python SDK call sets the model, system prompt and tools:

```python
from anthropic import Anthropic

client = Anthropic()

agent = client.beta.agents.create(
    name="Coding Assistant",
    model="claude-opus-5-6",
    system="You are a helpful coding assistant. Write clean, well-documented code.",
    tools=[
        {
            "type": "agent_toolset_20260401",
            "configs": [
                {"name": "web_search", "enabled": False},
                {"name": "web_fetch", "enabled": False},
            ],
        },
    ],
)

print(f"Agent ID: {agent.id}, version: {agent.version}")
```

The resulting definition, which has an ID and a version, is the agent.